**Our harness never computed confidence intervals. Does that block us from producing a valid hillclimb `SplitScore`?**

No. `SplitScore` is a score object in the hillclimb state schema (v2), the format handed from an adapter to the `report.html` renderer, and its interval bounds are optional:

```ts
{
  score:  number,
  ci_lo?: number,
  ci_hi?: number,
  n?:     number,
  significant?: boolean,
}
```

Only `score` lacks the `?` marker, so `{"score": 0.82}` fits the shape. You may add `ci_lo`, `ci_hi`, `n` and `significant` when you have them, and the renderer shows what is present and hides what is absent. Take care with `significant`, which is judged against the baseline: a value of `false` greys the score out and adds a "within noise" badge.